Does a Claude API application need one set of rules for streaming or displaying thinking under a fixed budget and another under adaptive thinking? It doesn't. Thinking blocks behave, display, stream, and get billed by the same rules in both cases, and the rules for thinking with tool use also hold when the budget is fixed. The fixed-budget setting in question is extended thinking, selected with thinking type `"enabled"` and `budget_tokens`, and deprecated on Claude Platform.